RocketReach's verify-email checks whether an email address that the user already has is deliverable. It makes three checks: it confirms the format, checks that the domain accepts mail, and probes the mailbox on the receiving mail server. The results it returns include valid, invalid and catchall. This component is part of the RocketReach plugin for Claude Code and Cowork in the Claude marketplace.